# Worked Example: Declaring a Custom Tool on a Bedrock Agent

Suppose a Managed Agents agent on Amazon Bedrock needs to look up orders through code that the client application runs. In the Anthropic Terraform provider (public beta), that tool is declared as a `tools.custom` entry on the `anthropic_beta_bedrock_agent` resource:

```terraform
tools = [{
  custom = {
    name              = "lookup_order"
    description       = "Returns the status of an order, given its order number."
    input_schema      = "{\"type\":\"object\",\"properties\":{\"order_number\":{\"type\":\"string\"}}}"
    permission_policy = { always_allow = {} }
  }
}]
```

All four attributes that a custom entry accepts appear here: `description`, `input_schema`, `name` and `permission_policy`. The schema marks each of them optional.

**The name.** `lookup_order` meets the rule for `name`, which must be unique, run from 1 to 128 characters, and use letters, digits, underscores and hyphens. A name such as `lookup order` would break the rule because of the space.

**The description.** This string says what the tool does. The agent sees it and uses it to help decide when to call the tool.

**The input schema.** `input_schema` holds JSON Schema defining the tool's expected input parameters. Its type is String, which is why the example writes the schema as quoted text with escaped quotation marks.

**The call.** The permission policy is evaluated by the server on each call. When the decision comes back as allow, the client runs the tool, in this case the order lookup, and sends a `user.custom_tool_result` event with the outcome.